Zero data retention (ZDR) arrangements do not cover Agent Skills, the Claude Platform feature for giving Claude reusable instructions, metadata and optional resources such as scripts and templates. Two kinds of data are affected: Skill definitions and execution data. Anthropic retains both according to its standard data retention policy, and the feature is listed as not eligible for ZDR.